A folder of old results files sits in the repository of a library-catalog tagging service, whose maintainer is about to search for a cheaper Claude model and effort level. She has written a rule: a candidate must clear the minimum score "comfortably" to replace production. Nothing defines "comfortably."

The missing number is the noise bar, the amount an eval score moves between runs of an identical configuration. Both the margin on the quality floor and the promotion rule, which decides when a candidate becomes the new incumbent, depend on it. It must be measured before the walk across model and effort cells begins. She has two ways to get it: rerun the incumbent configuration several times, or compute pass@k over the results files she already has. A candidate that passes by less than the noise bar then gets a second run before promotion.